The `pia-generation` skill belongs to the `privacy-legal` plugin in Anthropic's `claude-for-legal` GitHub repository. It writes a Privacy Impact Assessment (PIA) for a new feature, product or processing activity. Its final instruction tells Claude to end the output with a next-steps decision tree, following the `## Outputs` section of the plugin's CLAUDE.md. The skill sums up the division of labor in one line: "The tree is the output; the lawyer picks."